**The `match` block: narrowest scope, one app**

The `match` block of an Anthropic federation rule determines which Okta tokens the rule accepts in Workload Identity Federation to the Claude API. Lock it to the narrowest scope that fits the use case, for example by pinning `subject_prefix` to a full Client ID and `audience` to `https://api.anthropic.com`. Do not stretch a single rule over several Okta service apps; give every service app a separate rule.